A developer has just finished connecting a warehouse inventory assistant to the Claude API using its SPIRE identity. Two different tokens now appear in the flow, and he wants a clear sign that the trade between them worked.

In Workload Identity Federation with SPIFFE, the workload presents its JWT-SVID, the signed token naming its SPIFFE ID, to Anthropic's token-exchange endpoint. A successful exchange returns an `access_token` that starts with `sk-ant-oat01-`. That prefix marks the Anthropic access token, which is a separate thing from the JWT-SVID he sent.

The access token's lifetime is set by `token_lifetime_seconds` on the federation rule, for example `600`, and that setting does not govern the JWT-SVID. The Anthropic SDK refreshes the access token automatically before it expires. A failed exchange can instead return a `401` `authentication_error` with the message `Authentication failed`.